# Pre-built Agent Skills in the Claude API

An Agent Skill is a package of specialized expertise that extends what Claude can do. Anthropic's pre-built Agent Skills target work such as producing documents, analyzing data, and processing files. Four of them are available through the Claude API:

| Skill | ID | What it does |
|---|---|---|
| PowerPoint | `pptx` | Creates and edits presentations |
| Excel | `xlsx` | Creates and analyzes spreadsheets |
| Word | `docx` | Creates and edits documents |
| PDF | `pdf` | Generates PDF documents |

The verbs in that table differ. PowerPoint and Word cover both creation and editing, Excel pairs creation with analysis, and the PDF Skill generates PDF documents.

Skills reach Claude in stages, a design called progressive disclosure. At the first level, only metadata is involved: each Skill's name and description. That metadata is what the Skills API returns when you list Skills, and it is loaded at startup so that Claude can determine which Skills are available. The full instructions of a Skill are not loaded at this point. Discovery comes first, and the detailed instructions belong to a later level.

The pre-built set is not the limit. When a task depends on domain-specific expertise that the four document Skills don't carry, a developer can create a custom Skill. The Agent Skills Cookbook, at https://platform.claude.com/cookbook/skills-notebooks-01-skills-introduction, contains examples of building them.